**Copying from a remote machine pastes nothing new**

A machine-learning engineer connects from iTerm2 to a training server over SSH and runs Claude Code there in fullscreen rendering, a research preview. She selects a command with the mouse, switches to her notes and pastes, but the clipboard still holds older text.

Over SSH, Claude Code falls back to OSC 52, a terminal escape sequence for writing to the clipboard. Some terminals block it by default, and iTerm2 is one of them. She needs to turn on Settings → General → Selection → Applications in terminal may access clipboard. Running `/terminal-setup` in iTerm2 enables that setting for her. The toast that Claude Code prints after each copy tells her which clipboard path was used.